"Ship Code Faster with Claude Code on Vertex AI", an on-demand webinar on Anthropic's claude.com site, includes a segment on getting Claude Code up and running on Google Cloud's Vertex AI. Three setup topics are named for that part. The first is how the OAuth and API key authentication methods differ. The second is how environment variables behave across sessions, and the third is how to avoid silent auth (authentication) conflicts.